**Q: First week with the Anthropic C# SDK. I'd like an uploaded PDF to last just one day, and I want to log when it runs out. Where does that setting go?**

It sits beside `File` in the `FileUploadParams` that you pass to `client.Files.Upload`. One day is 86,400 seconds:

```csharp
FileMetadata temporary = await client.Files.Upload(new FileUploadParams
{
    File = new BinaryContent
    {
        Stream = File.OpenRead("doc.pdf"),
        FileName = "doc.pdf",
        ContentType = new("application/pdf"),
    },
    ExpiresInSeconds = 86400,
});
Console.WriteLine($"{temporary.ID} {temporary.ExpiresAt}");
```

The returned `FileMetadata` reports the expiry time in `ExpiresAt`, which is the value to log. The Claude Files API accepts 3,600 to 7,776,000 seconds, counted from the upload, and the setting can't be changed afterwards. It is not a guarantee of deletion. This code needs SDK 12.41.0 or later and no beta header.